**Q: The vendor offers an AI training opt-out. What questions does saas-msa-review ask about it?**

Under its step on opt-out scope and durability, the saas-msa-review skill in Anthropic's claude-for-legal commercial-legal plugin raises three questions. Does the opt-out cover all AI uses or only some? Does it survive renewals and updates to the terms of service (TOS)? Does it apply per user or per organization? The skill also observes that many vendors default to training and offer an opt-out buried in an admin console. For that reason it tells Claude to check whether the SaaS contract itself makes the default explicit.